Preponderance of the evidence is the standard on which an investigation memo says its findings rest. Under it, every issue is marked one of three ways (Sustained, Not Sustained or Inconclusive), and a single sentence of basis accompanies each finding in a table row. That table and the statement of the standard together form Conclusions, a section of the memo template in the internal-investigation skill that Anthropic publishes in the employment-legal plugin of its claude-for-legal GitHub repository.